Keeping sensitive details private is the reason Anthropic gives for where three things take place in its research-preview agent. Those three are approvals, logins and safety checks, and by Anthropic's account each of them happens inside the user's own cloud computer. The agent in question is Claude Duet, which users hand work off to through messages.